**Is there ready-made tooling for half-finished JSON in Claude's tool calls?**

*Before I spend a weekend writing a lenient JSON parser, someone tell me this exists already.*

It exists in two forms. When the Messages API streams a `tool_use` block, its `input` comes as partial JSON strings in `input_json_delta` events. One option is a library that does partial JSON parsing, such as Pydantic. The other is the streaming helpers in the Anthropic SDK, which handle the fragments for you.

If you work in Python or TypeScript, the helpers go a step further: those two SDKs give you access to the parsed `input` incrementally, while it is still streaming. When you only need the finished value, accumulating the strings and parsing them after `content_block_stop` also works.